Testing a Python MCP (Model Context Protocol) server for a ticketing company, QA engineer Anneliese files three requests. Stray spaces around text values should be trimmed, values changed after creation should be checked too, and parameters nobody defined should be rejected.

All three are settings on the Pydantic model that validates a tool's input. The example model in the Python MCP Server Implementation Guide, part of Anthropic's mcp-builder skill, sets them through `model_config`:

```python
class ServiceToolInput(BaseModel):
    '''Input model for service tool operation.'''
    model_config = ConfigDict(
        str_strip_whitespace=True,  # Auto-strip whitespace from strings
        validate_assignment=True,    # Validate on assignment
        extra='forbid'              # Forbid extra fields
    )
```

`str_strip_whitespace=True` auto-strips whitespace from strings, which covers her first request. `validate_assignment=True` validates on assignment, covering the second. `extra='forbid'` forbids extra fields, covering the third. `BaseModel` and `ConfigDict` are both imported from `pydantic`.